A game studio is moving its servers to a new hosting provider. Kenji, the platform engineer, prepares one request that swaps a great many old address ranges for new ones on the studio's approved list for the Claude API. It fails with HTTP status 400.

The beta IP Allowlist API, which manages an organization's list of IP address ranges, reports `ip_allowlist_too_many_changes`: the request adds and removes more ranges than one request can. The `details` object tells Kenji how far over he is:

```
added: number
removed: number
max_changes: number
```

`added` is the number of ranges the request adds, `removed` is the number it removes, and `max_changes` is the most changes one request can make. The remedy is to make the change over several requests. Each `POST /v1/organizations/ip_allowlist` call replaces the whole list and removes ranges it omits, so every step must include all the ranges Kenji is keeping at that stage.